Dmitri leads testing for a team that ships an MCP server. He has a list of scenarios to turn into repeatable checks, and some outdated checks to clear out. He wonders which operations Claude has available for that.

The MCPJam connector, which lets Claude create and manage evaluation suites in an MCPJam project, lists five tools named for suites and their cases:

```
create_eval_suite
delete_eval_suite
create_eval_case
create_eval_cases
delete_eval_case
```

Two of them refer to whole suites, one for creating and one for deleting. The other three refer to cases, with creation listed in both a singular form, `create_eval_case`, and a plural form, `create_eval_cases`. Dmitri needs an MCPJam account and access to the project before Claude can work on his suites.